An agent in Claude Managed Agents is a versioned object that is created once, through `POST /v1/agents` or the `ant` CLI:

```bash
ant beta:agents create --name "..." --model '{id: claude-opus-5-5}' \
  --system "..." --tool '{type: agent_toolset_20260401}'
```

Its definition has two required fields, `name` and `model`, and seven others: `system`, `tools`, `mcp_servers`, `skills`, `multiagent`, `description` and `metadata`. The launch-your-agent reference says to save both the `id` and the `version` from the response, and versions start at 1.